**How to put a hard deadline on raw-HTTP event polling for Claude Managed Agents (Python, httpx)**

Start by asking whether you need raw HTTP at all. The Python SDK methods `client.beta.sessions.events.list()` and `client.beta.sessions.events.stream()` handle timeout and retry sanely and are the preferred route. The steps below are for code that bypasses the SDK.

1. Target `GET /v1/sessions/{id}/events`. It is a plain paginated GET that returns immediately rather than a long-poll, and it takes `limit` (default 1000) and `page`.
2. Do not count on the library timeout. `httpx.Timeout(120)`, like `timeout=(5, 60)` in `requests`, is a per-chunk read timeout that restarts each time a byte arrives. Heartbeats, a wedged chunked-encoding body or a misbehaving proxy can trickle bytes and block the call indefinitely. Neither library includes a total wall-clock timeout.
3. Track elapsed time at the loop level with `time.monotonic()`, and cancel any single request that exceeds its time budget.

```python
import asyncio, time

async def poll(http, session_id, handle, total=600, per_request=30):
    # http: an httpx.AsyncClient already set up with base URL and auth
    deadline = time.monotonic() + total
    while time.monotonic() < deadline:
        try:
            resp = await asyncio.wait_for(
                http.get(f"/v1/sessions/{session_id}/events",
                         params={"limit": 1000}),
                timeout=per_request,
            )
        except asyncio.TimeoutError:
            break
        handle(resp)
        await asyncio.sleep(2)
```

The time values are examples, and paging with `page` is omitted for brevity. Here `asyncio.wait_for()` cancels the request after 30 seconds regardless of how many bytes have trickled in. A watchdog thread is another way to enforce the same cap.